**Q: I pointed `ANTHROPIC_BASE_URL` at our gateway and expected Claude Code to pick up its models automatically, but nothing new shows in `/model`. Isn't discovery on by default?**

No, gateway model discovery is opt-in. Enable it with this variable, either in your own environment or through managed settings:

```
export CLAUDE_CODE_ENABLE_GATEWAY_MODEL_DISCOVERY=1
```

The default is off for a reason: a gateway backed by a shared API key would otherwise expose every model that key can reach to every user. With the variable set and a gateway that exposes the Anthropic Messages format, Claude Code can query `/v1/models` at startup and add the results to the `/model` picker.